A successful test of connector sign-up with Claude, in beta on Claude Platform, follows a fixed order. After signing in with the test Claude account, you see Claude's approval page. Approving leads to your sign-up steps, if you have any, and then your permission screen. Allowing access returns you to Claude with the connector connected. Confirm that your privacy policy and terms appeared before the account was created, then remove the custom connector used for the test.